Client-side managed settings are the Claude Code managed settings on the machines that run sessions. Deploy them to the machines running Claude Desktop Code tab sessions before you rename a Claude apps gateway policy's `cli` key to `code`. A policy's `code` settings apply in the Code tab only when, among other conditions, the session machine's managed settings name the gateway. For SSH sessions, the machine that needs them is the remote host.